**What is Ambiguous? I saw the name among the plugins for Claude.**

Ambiguous is a plugin listed in the Claude marketplace, and its page there carries an "Add to Claude" button for connecting it. The listing describes the product as "the workspace built for human-AI collaboration." The idea it presents is a shared workspace of productivity apps in which work flows between a human team and that team's AI agents. Its tagline puts it this way: "17 productivity apps reimagined so work flows between your team and agents." Those descriptions are the listing's own claims about Ambiguous.